A platform engineer at a logistics firm reused the request-pacing code that worked well for one vendor when he connected a second one. The second vendor began refusing calls anyway, and he can't see why the same logic behaves differently.

One explanation appears in Anthropic's article "How to integrate APIs seamlessly" (October 27, 2025): each API vendor implements rate limiting differently. Rate limiting is the cap a vendor places on how many requests it accepts, and the article says vendors count against that cap in different ways. Some count by user, others by IP address, and some by API key. So the engineer needs to find out which of the three the new vendor counts. The article observes that teams usually build this knowledge through months of debugging specific failure patterns rather than through upfront design.